**Q: Can agent permissions depend on circumstances, like the time of day or how sensitive the data is?**

They can, and Anthropic's guide "Zero Trust for AI agents" makes this its Enterprise-tier permission model: attribute-based access control (ABAC) with context-aware policies. Authorization decisions take in attributes of the request, including time, location, data sensitivity and risk score, and permissions adjust dynamically based on that context. One example the guide gives is restricting an agent to operating hours so that it cannot be exploited outside of them. Enterprise is the tier the guide says most organizations with significant deployments should target, one step above the role-based access control used at the Foundation tier.